OAuth, configured as the MCP authorization spec describes, is the second authentication layer recommended for MCP tunnels on Claude Platform (research preview). It belongs on every upstream MCP server, that is, each server behind the tunnel. The tunnel has transport authentication already, and OAuth adds defense in depth on top of it. OAuth also allows user-level authorization at the data layer.